While writing a gateway rule that requires a name header on every event-related call, an administrator notices that agents can no longer discover what they may subscribe to. The blocked call is `events/list`, the method through which a server lists its event types in the MCP Events extension (SEP-3415, created 2026-10-05, status Final).

Over Streamable HTTP, the `Mcp-Name` header copies `params.name`. Because `events/list` has no `params.name`, it carries no `Mcp-Name` header, and a correct client leaves it out. The `Mcp-Method` header is still present, set to the JSON-RPC method name as on every request:

```http
POST /mcp HTTP/1.1
Mcp-Method: events/list
```

The administrator's rule should expect `Mcp-Name` on `events/poll`, `events/stream`, `events/subscribe` and `events/unsubscribe`, and recognize the listing call by its `Mcp-Method` value.